**Decision guide: standard or beta path for a Claude batch in Java**

The Claude Java SDK reaches the Message Batches API through two client paths. Three questions settle which one to use and how.

**Does the batch need a beta feature?** If not, stay on `client.messages().batches()`. If it does, use `client.beta().messages().batches()` and name the feature with `.addBeta(...)` on the outer `BatchCreateParams` builder, never on the nested `Request.Params` builder.

**Is the goal a higher output limit?** The beta `output-300k-2026-03-24` allows `max_tokens` of up to 300,000 in batches, provided the model supports it. It is switched on with `.addBeta("output-300k-2026-03-24")`.

**Which model will run the requests?** For Claude Opus 5.6 or Claude Sonnet 5.6, that particular beta is unavailable, so it gives no reason to leave the standard path.

Once the path is chosen, the class names follow from it:

| | Standard | Beta |
|---|---|---|
| Client path | `client.messages().batches()` | `client.beta().messages().batches()` |
| Params package | `com.anthropic.models.messages.batches` | `com.anthropic.models.beta.messages.batches` |
| Create params | `BatchCreateParams` | `BatchCreateParams` |
| Batch object | `MessageBatch` | `BetaMessageBatch` |
| One request's result | `MessageBatchIndividualResponse` | `BetaMessageBatchIndividualResponse` |

The table shows an asymmetry. What you send keeps its name and changes package, which holds for `BatchResultsParams` too. What comes back is given a `Beta` prefix.